Whether Claude Data's certified queries (approved queries that dashboards can reuse) and live sharing (shared dashboards that show results from the sharer's connections) start switched on depends on the plan. On one plan type, both are on by default, and that is the Claude Team plan. Enterprise differs: live sharing stays off by default there, and certified queries turn on by default for most Enterprise organizations on January 6, 2027.